Standard token costs for the retrieved content are the entire bill when Claude reads a page or PDF from a URL on the Claude API. What determines the cost is how much fetched content enters the conversation context, since the fetch itself has no fee. This holds for a regular Messages API request and equally for a request sent through the Message Batches API. The feature priced this way is the web fetch tool, `web_fetch`.